**Is on-demand compaction generally available yet, and is it limited to the newest Claude models?**

It's still in beta and covers select models, but the list reaches back several versions. On the Claude API's Messages API, with the `compact-2026-09-04` beta header, these models accept the `compaction` parameter for an application-triggered summary:

| Family | Versions |
| --- | --- |
| Claude Fable | 5.2, 5.1, 5 |
| Claude Mythos | 5.2, 5.1, 5, Mythos Preview |
| Claude Opus | 5.6, 5.5, 5, 4.8, 4.7, 4.6 |
| Claude Sonnet | 5.6, 5.5, 5, 4.6 |
| Claude Haiku | 5.5 |

This table is for the Claude API only. Amazon Bedrock, Claude Platform on AWS and other platforms have their own lists, so check yours separately.